**Update Bundle Domain (Claude Tag API, beta)**

Update Bundle Domain, in Anthropic's beta Claude Tag API, changes a Bundle Domain, the entry that allows or blocks requests in sessions that can use a Bundle. The Bundle Domain keeps its identifier through the change. Any field omitted from the request stays as it was, and this holds for fields inside `match` too. One condition applies: a request that changes `action` must also send `ports`, `methods`, and `path_patterns`.

```
POST /v1/organizations/claude_tag/bundles/{bundle_id}/domains/{domain_id}
```